**Q: how do i get devtools in Claude Desktop? debugging an MCP App**

Turn on Developer Mode first. In Claude Desktop, go to **Help > Troubleshooting** and click **Enable Developer Mode**. You will know it worked when a **Developer** menu shows up in the menu bar. After that, a keyboard shortcut opens Developer Tools, and it differs by operating system:

- Mac: `Cmd+Option+I`
- Windows: `Ctrl+Shift+I`

These are browser developer tools, so you can use them to inspect your MCP App while it is running in a Claude Desktop conversation.